**Q: Which Anthropic headers go on a memory version redact call on Bedrock?**

Two are accepted, and both are optional. The beta Redact a Memory Version endpoint of the Claude API on Amazon Bedrock, which redacts one entry in a memory's change history, takes `anthropic-version` as a string and `anthropic-beta` as an array of AnthropicBeta values. Anthropic's example request sends both of them, with these values:

```bash
-H 'anthropic-version: 2026-10-21' \
-H 'anthropic-beta: managed-agents-2026-04-01'
```

Those two headers are separate from AWS authentication. The same example request is also signed with AWS SigV4 and carries the AWS session token in an `x-amz-security-token` header.